`eval-viewer/generate_review.py` is the script that the `skill-creator` skill, from the anthropics/claude-plugins-official repository, uses during the evaluation stage of building a skill. After test prompts have been run by Claude with access to the skill under development, Claude uses this script to show the user the results so they can look them over. The script also lets the user look at the quantitative metrics.